**Q: We split our Anthropic Terraform setup: one config creates the workspace, a second deploys Managed Agents resources into it. How do I stop the second one from deploying to the wrong workspace if someone has the wrong login active?**

Add `workspace_id` to the provider block of the second configuration. On the Claude API, the credential normally determines the workspace, and with `workspace_id` set the provider stops whenever that credential acts in a different one. The argument works as a guard in that case. Its role changes for a personal key or a service account key that is scoped to the organization: with those keys, `workspace_id` is what determines the workspace, in place of the credential.